A vending-machine operator wants its five best-earning locations ranked. The sales tool is described as "Runs a query," and the scripts from `claude-opus-5-6` have to guess what comes back and what the columns are called.

In programmatic tool calling on the Claude API, Claude's code calls the tool from a code execution container (version `code_execution_20260120` or later) and receives the `tool_result` text as a string. The tool description tells Claude what that string holds, and more detail about the output format and schema means better handling. A stronger description: "Execute a SQL query. Returns a list of rows as JSON objects, each with location (string) and revenue (number)." Told that the output is JSON, `claude-opus-5-6` attempts to deserialize and process it in Python:

```python
import json

rows = json.loads(await query_database({'sql': '<sql>'}))
top = sorted(rows, key=lambda x: x['revenue'], reverse=True)[:5]
```